**`Bash(ls *)` versus `Bash(ls*)`**

These two Claude Code permission rules differ by one space, and that space before the trailing `*` is part of the rule. `Bash(ls *)` matches `ls -la` and the bare `ls`, but `lsof` doesn't match. `Bash(ls*)` has no space, so the wildcard continues directly from the letters `ls` and takes in `lsof` too.

```
Bash(ls *)    matches ls -la, ls       doesn't match lsof
Bash(ls*)     matches ls -la, lsof
```